Tenants with existing Microsoft Entra registrations that produce v1.0 tokens are the ones served by the default in the Claude Console wizard for connecting Azure workloads, where the issuer version starts at v1. If your Azure managed identity receives v2.0 tokens instead, the default does not fit. The Anthropic federation issuer then needs `issuer_url` set to `https://login.microsoftonline.com/<TENANT_ID>/v2.0`. To get it in the **Connect workload** wizard, change the **Token issuer** selector to **v2.0 (login.microsoftonline.com)**.